Volunteers run a community radio station on donations, and the manager has asked that its show-notes agent spend as little as possible. The developer has given the agent a single low-cost helper and wonders whether anything else could raise the bill.

One default could. In Claude Managed Agents (beta), the `multiagent_20261001` type has dynamic workflows on unless told otherwise. They let the agent launch a workflow run, a background job of many agents, and each of those agents consumes tokens. When cost has to stay down, the block states `"workflows": {"type": "disabled"}` outright, as in this Python example:

```python
agent = client.beta.agents.create(
    name="Show notes lead",
    model="claude-opus-5-6",
    multiagent={
        "type": "multiagent_20261001",
        "subagents": {"type": "enabled", "predefined_agents": [helper.id],
                      "inline_agents": {"type": "disabled"}},
        "workflows": {"type": "disabled"},
    },
)
```

The manager should be told that workflows are off and that `{"type": "enabled"}` brings them back.